**Can a pasted log be mistaken for a tool result?**

*I'm strict: async results on the Claude API only ever go in `tool_result` blocks. So text a user pastes can't be confused with one, right?*

It still can. Outside text also arrives through `user` messages, for example a log the user pastes or a message your application relays. While an async call is running, that text is sometimes treated as the call's result, even if you deliver real results only in `tool_result` blocks.

Suppose a check is pending and someone pastes an old log reporting success. It may be read as the check's outcome. Handle it as you would tool output: don't depend on Claude's reading of the text to hold back a risky step. Have your code refuse the call until your records show the check passed.